A wedding photographer plans her shoots in conversations with Claude and keeps leaving the chat to check the sky, the smoke and the pollen at each venue. She wants those conditions in the same place as her planning.

The Tomorrow.io Weather MCP App, listed in the Claude marketplace, covers this need. Its listing also calls it Tomorrow.io Weather Widgets. It places interactive widgets for weather, air quality, pollen and wildfire risk directly inside Claude conversations, with live forecasts and conditions for any location. She adds it with the "Add to Claude" button on its listing at claude.com/marketplace/plugins/tomorrow-io-weather-mcp-app. After that, she can ask about the weather, air quality, pollen or wildfire risk at a venue anywhere in the world and see the answer as a widget in the conversation.